**Which crates and features do typed tools and structured outputs need?**

*I ran `cargo add anthropic` and assumed that covered everything. Now I want to define Claude tools as Rust structs and parse replies into my own types. What else goes in my project?*

Both of those patterns in the Anthropic Rust SDK (beta) are set up with the same command:

```bash
cargo add anthropic schemars serde --features anthropic/schemars,serde/derive
```

It adds three crates and switches on two features. `anthropic/schemars` enables the SDK's `schemars` Cargo feature, and `serde/derive` enables the derive feature of `serde`. With those in place, your structs can derive `serde::Deserialize` and `schemars::JsonSchema`, the two derives used for typed tool inputs (`Tool::for_type`) and for structured outputs (`parse()`). The SDK is async, so the project also needs the Tokio runtime, added with `cargo add tokio --features macros,rt-multi-thread`.